**Plugin options in a project's settings file no longer apply**

To set option values for a Claude Code plugin, put them in user settings, pass them through `--settings`, or deliver them in managed settings. A project's `.claude/settings.json` stopped working for this purpose on July 11, 2026, when Claude Code 2.1.207 limited the honored locations to those three. The settings key affected by the restriction is `pluginConfigs`.